**Q: We still run `claude-opus-4-6` and `claude-haiku-4-5-20251001`. I assumed Linked billing is only for the 5-series, so must we upgrade first?**

No, both are supported. Linked billing, a Claude API beta in which customers pay for usage through their own Claude organization, covers these models:

- Fable: `claude-fable-5-2`, `claude-fable-5-1`, `claude-fable-5`
- Mythos: `claude-mythos-5-2`, `claude-mythos-5-1`, `claude-mythos-5`, `claude-mythos-preview`
- Opus: `claude-opus-5-6`, `claude-opus-5-5`, `claude-opus-5`, `claude-opus-4-8`, `claude-opus-4-7`, `claude-opus-4-6`, `claude-opus-4-5-20251101`
- Sonnet: `claude-sonnet-5-6`, `claude-sonnet-5-5`, `claude-sonnet-5`, `claude-sonnet-4-6`
- Haiku: `claude-haiku-5-5`, `claude-haiku-4-5-20251001`

That is 20 model IDs in total, and your two appear in the Opus and Haiku lines.